The product manager of an online bookstore wants to change who sees the chat bubble during a holiday sale. Each adjustment currently means filing a ticket and waiting for engineers to ship a release.

For Zoom Contact Center, the partner-built Zoom plugin in Anthropic's knowledge-work-plugins repository describes a web chat campaign launch scenario with exactly this goal: the product team controls targeting in admin without a code redeploy. The engineers set up the site with four steps:

1. Add the campaign web tag script.
2. Wait for `zoomCampaignSdk:ready`.
3. Call `open/show/hide/close` programmatically as needed.
4. Listen for engagement events for analytics and CRM writes.

The order matters in the flow: the ready signal comes before any programmatic control of the chat. With that code in place, the manager adjusts targeting from the admin side, while the engagement listeners feed the analytics and CRM records.